If the security scan in Anthropic's directory fails an update to a published plugin, the versions pushed after it also wait until an Anthropic reviewer clears the plugin. The listing itself stays available in the meantime. An update that fails its checks, or that is held for review, doesn't replace what the listing offers. Until some new version is actually published, the listing continues to serve the last published version.